**What does Anthropic's call coach skill actually hand a rep after a discovery call?**

A scorecard for that call. The call coach skill, described by Anthropic business development rep John Albert in August 2026, evaluates Gong transcripts against the team's discovery call playbook and gives specific feedback based on the conversation. That feedback has four parts: the top three things done well, the top three areas to improve, an explicit pass or fail score on the team's criteria, and a single highest-leverage thing to practice next. Albert presents discovery calls as a part of the outbound motion that the team is working to improve with Claude.